Claude can start responding in a Slack channel where it was off, or reply in front of a guest where it used to stay silent, after a stored value is removed. The first can follow from dropping a stored `false`, the second from dropping a `restrict` guest policy, since the inherited value takes over. Both are effects of clearing a setting with `null` in the Claude Tag API (beta, Claude Enterprise organizations only).